# Gained, lost, hidden: a feature ledger for Claude Opus 4.8 versus Claude Fable 5.2

Four platform features shift when Messages API traffic moves from Claude Opus 4.8 to `claude-fable-5-2`. Two are gains, one is a loss, and one keeps working but hides something from the client.

| Feature | Claude Opus 4.8 | Claude Fable 5.2 | Entry |
|---|---|---|---|
| Prompt caching minimum | 1,024 tokens | 512 tokens | Gained |
| Fast mode | `speed: "fast"` returns an error | Supported in Messages API requests | Gained |
| Priority Tier | Supported | Not supported | Lost |
| Advisor tool (beta) advice | Can be plaintext | Encrypted | Hidden |

The caching gain needs no code change. A 700-token prompt was too short to cache on Claude Opus 4.8 and can create a cache entry on Claude Fable 5.2, so prompts near the minimum deserve a review.

Fast mode is opt-in, which means requests that never set `speed: "fast"` stay as they are. Requests that do set it can run in fast mode at fast mode prices on Claude Fable 5.2, so remove `speed` unless you want that. A retry or any other call still sent to Claude Opus 4.8 must leave `speed` out.

The Priority Tier loss matters to organizations with a commitment, and they have to plan capacity separately.

The advisor tool pairs the model doing the work, the executor, with a second model that gives it advice. A Claude Opus 4.8 executor could use an advisor that answers in plaintext, such as Claude Opus 4.8. A Claude Fable 5.2 executor accepts only Claude Fable 5.2 or Claude Mythos 5.2, and both return an `advisor_redacted_result` block whose text the client can't read. Code that depends on that text has to go.